`apiconnector:master` is a Zoom classic OAuth scope in the Conference Room Connector (CRC) group that allows an app to view and manage a sub account's API Connector information. Seven APIs are associated with it: List API Connectors, Get an API Connector, Create an API Connector, Update an API Connector, Delete an API Connector, Get an API Connector's private key and Update an API Connector's private key. The entry is in `classic-scopes.md`, within the Zoom plugin in anthropics/knowledge-work-plugins.